**Q: Does the bio-research plugin have one function that runs a whole scRNA-seq integration? What goes in and what comes back?**

It does. The scRNA-seq integration reference in the scvi-tools skill of Anthropic's bio-research plugin defines a complete-pipeline function, `integrate_datasets(adatas, batch_key="batch", labels_key=None, n_top_genes=2000, n_latent=30)`. The `adatas` argument is a dictionary of {batch_name: AnnData}, one entry per dataset. `labels_key` optionally names the cell type labels, `n_top_genes` is the number of highly variable genes, and `n_latent` is the number of latent dimensions. The function returns two things: the integrated AnnData and the trained model.

```python
adatas = {
    "study1": sc.read_h5ad("study1.h5ad"),
    "study2": sc.read_h5ad("study2.h5ad"),
    "study3": sc.read_h5ad("study3.h5ad")
}

adata_integrated, model = integrate_datasets(
    adatas,
    labels_key="cell_type"
)
```